While testing a wedding catering planner on `claude-haiku-5-5`, a developer forced a handover between models and compared transcripts. Claude had summarized the guest count, called a venue lookup tool, received its result, begun drafting a menu, and refused. The replacement model had the guest summary available, yet it wrote the menu from its first line.

Resumable Messages, the Claude API beta that these requests enable, explains the difference. When another model takes over a refused turn, it sees text from the refused output only if a tool result comes after that text. The venue result followed the summary, so the summary was visible. No tool result followed the menu draft, so the new model started that text again after the `fallback` block, which marks the handover.

The planner should hide the earlier menu draft on screen while keeping it in `messages`.